`TryPickText` is a method on the content blocks of a Claude API response in the Anthropic C# SDK. When a block is a text block, the method succeeds and hands it back through an `out` variable whose `Text` property holds the text. In this loop, `message` is the result of awaiting `client.Messages.Create(parameters)`, and `message.Content` holds its blocks.

```csharp
foreach (var block in message.Content)
{
    if (block.TryPickText(out var textBlock))
    {
        Console.WriteLine(textBlock.Text);
    }
}
```